Tracking the cost of Claude's web search tool takes two kinds of numbers, and the Messages API response holds both in `usage`. Token consumption appears in fields such as `input_tokens`, `output_tokens`, `cache_read_input_tokens` and `cache_creation_input_tokens`. The search count is nested one level deeper, under `server_tool_use`:

```json
"usage": {
  "input_tokens": 6039,
  "output_tokens": 931,
  "server_tool_use": {
    "web_search_requests": 1
  }
}
```

The full path to read is `usage.server_tool_use.web_search_requests`.